**What a Claude Haiku 5.5 thinking block depends on**

The validity of a Claude Haiku 5.5 thinking block, the content block that holds the model's reasoning, rests on three things sent ahead of it in a Messages API request:

- the `system` prompt
- the `tools`
- every earlier entry in `messages`

A change to any of them invalidates the block. Conversations should be append-only, meaning new turns go at the end while earlier content stays exactly as it was sent.